Handling 10,000 monthly candidate screenings with 12 interviewing staff instead of 33 saved one company over $400,000 a year in recruitment costs, Anthropic reported in its November 2025 article "Building AI agents for startups." Margins on EBITDA (earnings before interest, taxes, depreciation and amortization) improved by 30%. The tool was Micro1's technical interview platform, which is powered by Claude, and the customer was Legal Soft.